"Does anything stick around after a round is generated?" a new teammate asks the developer of a pub-trivia app. The app uploads a reusable pack of question-writing rules through the Claude API, and the developer had guessed that the pack and its runs leave nothing behind.

The pack is a custom Agent Skill, a bundle of instructions and optional resources that Claude uses when relevant, and the guess is wrong. Agent Skills is not covered by zero data retention (ZDR) arrangements. Two kinds of data are retained under Anthropic's standard data retention policy: Skill definitions, such as the question-writing rules, and execution data from running the Skill. An organization that has a ZDR arrangement gets no exception, since the feature is not eligible for ZDR. The accurate answer for the teammate is that both kinds of data follow the standard policy.